To get AI assistants that understand their own technical challenges and business requirements, teams were creating domain-specific agents, Anthropic reported in a guide reflecting insights as of August 2025. These specialized agents sat on top of agentic coding platforms. The platform that the guide, "Scaling agentic coding across your organization," names as its example is the Claude Code SDK.